**Q: Bedrock AgentCore: what is it for?**

Amazon Bedrock AgentCore is for deploying agents and operating them at scale. That is the role given to it in Anthropic's financial services guide to building autonomous AI agents, which labels it IaaS, short for infrastructure as a service. The guide names AgentCore as one of four services and solutions that support agentic development on AWS, beside Anthropic's Financial Analysis Solution, the Model Context Protocol and the Strands Agents SDK. Of the four, AgentCore is the one that the guide ties to deployment and operation at scale.